An engineering director wants to try GitLab with Claude in one team's channel for a few weeks. His plan is to save the token now and sort out who gets access later.

In Claude Tag, that order gives a wider rollout than he intends. The first credential added for a service from the **Claude's connectors** tab is on in every workspace and channel as soon as it's saved. If this is the organization's first GitLab credential, clicking **Connect** turns the GitLab connector on everywhere, and new threads pick it up on their own.

To give the connector narrower reach, he should check where a new connector applies before saving it. The time to do that is before clicking **Connect** on the form at **Organization settings > Claude Tag > Claude's connectors**.